Zoom's 100/day limit on meeting and webinar create or update operations is counted per user and resets at 00:00 UTC. The rate limiting guide in the Zoom plugin for Claude explains that it applies to all Meeting/Webinar IDs hosted by a specific user. The guide's advice for bulk-creating meetings is to distribute the work across multiple host users.